**Model, effort, thinking and fast mode count as kept changes**

The removal check of a measured latency search, an eval-based comparison of speed changes for a Claude API workload, treats four sweep settings as kept changes: model, effort, thinking and fast mode. This applies whenever a chosen result sets one of them differently from the baseline, the current setup. Removing such a setting means putting the baseline's value back for one test. Caching gets no exemption, and is removed once like every other kept change.